A business school student is profiling a publicly traded manufacturer and cannot tell which regulatory document holds executive pay and which holds news of a recent acquisition.

The company research guide for Task 1 of the initiating-coverage skill, in Anthropic's anthropics/financial-services repository on GitHub, pairs four SEC filings with what each provides for a public company. The latest 10-K gives the business description, risk factors, MD&A (management's discussion and analysis) and financials. Recent 10-Qs give quarterly updates. The DEF 14A, which is the proxy statement, covers executive compensation and board composition. The 8-Ks report material events, acquisitions and management changes.

Following that list, the student opens the DEF 14A for pay and looks through the 8-Ks for the acquisition. The guide counts all four filings as primary company sources.